**What data does the Claude for Manufacturing bad actor ranking need, and is a live connection required?**

The ranking, a batch mode of the plugin's breakdown-diagnosis skill, needs maintenance history across the asset base, not just for one machine. A live connection is not required. With live history for all assets, Claude is to produce a full ranking. With exported history, the ranking is also full, but it is only as fresh as the export, and that freshness is stated.

If only some assets are covered, Claude is told to rank what is covered, list what is not, and never imply that the uncovered assets are clean.